Two shell commands from a video-subtitling agent go through the same tool, yet one lists files and the other erases a folder. The developer wants them handled differently, and a single yes-or-no setting for the tool cannot tell them apart.

The `auto` permission policy in Claude Managed Agents (beta, header `managed-agents-2026-04-01`) judges calls individually. Before a call runs, the server evaluates it using context such as the tool, the input of that call, the calls the agent made earlier, and your intent, which means what you have asked for. Two `bash` calls can therefore get different treatment. To place the agent toolset under it, include this Python entry in `tools`:

```python
{
    "type": "agent_toolset_20260401",
    "default_config": {"permission_policy": {"type": "auto"}},
}
```

No person reviews a call that the server allows, so choose `always_ask` for any tool that needs human review.